**`always_ask` for an agent already in use: the first two steps**

`{"type": "always_ask"}` makes each call wait for approval, and adding it to an existing agent in Claude Managed Agents on Amazon Bedrock (beta) starts like this:

1. Read the agent. Update it with the policy on the toolset and on each `configs` entry showing a different one.
2. Read the agent again. Update any entry that still shows another policy.

Each of these updates replaces `tools`, so each request must include everything in `tools` that should remain, including entries that disable tools.